Sending a message and reviewing past messages in Zoom Contact Center fall under different classic OAuth scopes in the reference kept by the Zoom plugin for Claude (anthropics/knowledge-work-plugins). The Send a message API goes with `contact_center_messaging:write:admin`. The three history APIs, which are List work item message history, List email message history and List message history, go with `contact_center_messaging:read:admin`.